**Q: I've been shipping orders for years, and some of them go overseas. Before I try the Shippo plugin in Claude, I want to confirm something: it can actually buy international labels with the customs paperwork, and not just show me prices, correct?**

Correct. The Shippo plugin for Claude does both jobs. On the pricing side, it lets you compare live shipping rates and pick the cheapest or best option. On the purchasing side, it lets you buy and print labels, both domestic and international, with customs declarations. For an overseas order, you could compare the live rates, choose the option that suits the parcel, and then buy and print the international label with its customs declaration.